The maker of a pub trivia app is drafting a "how it works" note for contributors. Claude records scores through a function with enforced argument types, and the draft says that questions and answers are never kept once the reply comes back.

"Never" needs qualifying. The app uses strict tool use on the Claude API, where `strict: true` makes tool inputs follow a JSON Schema. In such requests, prompts and responses are not retained beyond the API response, with these exceptions:

- The model in use has its own data retention requirements, and they apply.
- Retention is needed to comply with law or to combat misuse.

The note should carry both exceptions, and the maker should look up the requirements of the chosen model. Tool schemas follow a separate rule: they are cached for up to 24 hours since last use.